Jonas, a product manager, wants Claude to read his team's Linear tickets while it works on a feature, but Linear is nowhere among the tools in his session. He has never linked Linear to his claude.ai account.

The session runs in a Claude Code self-hosted environment, which places cloud sessions on runners inside the company's network and is in public beta on Team and Enterprise plans. Linear is one of the claude.ai connectors, alongside others such as GitHub and Slack. A connector that hasn't yet been connected in claude.ai Settings isn't listed in a self-hosted session.

Jonas takes two steps, in this order:

1. He connects Linear in claude.ai Settings.
2. He starts a fresh session, which is how a newly added connector gets picked up.